**Interrupted commands, intact files: changing DNS on a live AKS pool**

Expect running commands to be cut off, but `/workspace` files to survive, when LocalDNS is disabled on an AKS pool already serving self-hosted Claude Managed Agents in `closed` or `gateway` mode. The cause is a reimage of every node in the pool. First use the test in the release archive's documentation to see whether this per-node DNS proxy is on. If so, prepare `localdns.json` from Microsoft's LocalDNS template with its top-level `mode` at `Disabled`, and apply it:

```bash
az aks nodepool update --resource-group my-group --cluster-name my-cluster --name mypool \
  --localdns-config ./localdns.json
```